The CopilotKit finance assistant quickstart in anthropics/claude-quickstarts is started by hand with three commands, the second of which is needed only once:

```sh
npm install
ant apply agents environments
npm run dev
```

The dev servers put the runtime on port 8787 and the web app on port 5173. Three more scripts exist: `npm run build` builds the frontend to `web/dist`, `npm start` runs the production server with the API and built frontend on one port, and `npm run typecheck` typechecks both workspaces.